A Messages API request written in another language with one of the Client SDKs may end generation at a chosen string or carry a header for a beta feature. Moving that request into Swift code that uses Apple's Foundation Models framework loses both settings. Apple's provider protocol gives them no form, and so the Claude for Foundation Models package (beta) does not expose them. In Claude API terms, the missing options are stop sequences and beta headers.